Halfway through the season, a ski rental company decides to move its booking assistant off Amazon Bedrock, with the destination still undecided. Its developer wonders whether hand-written code that coerces boot sizes into integers will be needed on the new host.

The relevant feature is strict tool use: `strict: true` on a tool definition holds Claude's tool inputs to the tool's JSON Schema, with type safety guaranteed when the stop reason is `tool_use`. It is available through the Messages API, for all models, on these platforms:

- Claude API
- Amazon Bedrock
- Amazon Bedrock (bedrock-runtime)
- Claude Platform on AWS
- Claude Models on Google Cloud (Anthropic managed)
- Claude Models on Google Cloud (Google managed)
- Microsoft Foundry

A move to any of these leaves the feature available, so the rental tools can be marked `strict: true` on whichever one the company picks.